**`aws secretsmanager create-secret` for Claude apps gateway**

`aws secretsmanager create-secret` creates the three AWS Secrets Manager secrets in Anthropic's Claude apps gateway AWS example (a working example, not a supported production deployment):

```bash
aws secretsmanager create-secret --name gateway-jwt-secret \
  --secret-string "$(openssl rand -base64 32)"
aws secretsmanager create-secret --name gateway-oidc-client-secret \
  --secret-string '<your-okta-client-secret>'
aws secretsmanager create-secret --name gateway-postgres-url \
  --secret-string "$GATEWAY_POSTGRES_URL"
```

Record the ARN that each call prints, since the ECS task definition refers to secrets by ARN. A literal `--secret-string` value appears in the process table and in audit/EDR logs. On a shared or monitored host, write it to a `0600` file and pass `--secret-string file://<path>`.